An online tutoring marketplace sends the Claude API requests of every school it serves from one organization, mixed with its own internal test calls. The lead engineer worries that if one school's account misbehaves, nothing in the traffic shows which customer sent what.

User profiles on Claude Platform address this. A user profile stands for one end customer of a platform, and it lets Anthropic tell that customer's traffic apart from the platform's own traffic and from the traffic of its other end customers. With that separation, a restriction or a ban can apply to a single user profile. The marketplace creates a profile for each school and then sends that profile's ID on every request it makes for that school, since the ID on the request is what attributes the traffic to the right end customer.